**`check-gateway` and receivers that need a vault credential**

`cma-server check-gateway`, part of self-hosted Claude Managed Agents, sends agent tokens to a receiver (an MCP server or gateway) but never includes a vault credential. Against a receiver that demands that credential before it lists tools, the command always fails. Test that kind of receiver in a session instead.

One question stays open either way. The command doesn't show, and a session doesn't show, whether the receiver rejects a vault credential that arrives without an agent token. Ask the receiver's owner to confirm that behavior.